How you clear a leftover worktree directory for a Claude Code background session depends on your hooks. Copy out wanted files first, then match your case:

- No `WorktreeCreate` hook manages it: `Ctrl+X` twice on the row in agent view (research preview) discards the files.
- `WorktreeCreate` manages it and `WorktreeRemove` exists: the same shortcut tries removal with your hook.
- `WorktreeCreate` manages it without `WorktreeRemove`: only manual removal works.

Manual removal followed by another `claude rm <id>` fits all three. These steps answer the `claude rm` message `files that weren't checked against a repository`.